A controller is three days into close and has just been told the automated run finished. She wants to know where the results are, and whether any journal entries have already hit the books without her seeing them.

With the Month-End Closer managed-agent template in the GitHub repository anthropics/financial-services, the results are in one spreadsheet. The `poster` worker, the tier that holds the `Write` and `Edit` tools, produces the close package at this path:

```
./out/close-package-<entity>-<period>.xlsx
```

The placeholders `<entity>` and `<period>` stand for the entity and the period being closed, so she looks in `./out/` for the file that matches hers.

As for the books, the run has not changed them. Journal entry (JE) drafts are staged, not posted to the general ledger (GL). Despite its name, `poster` has no connectors, and the template's only connector, internal-gl, is read-only.